**Our sync job retrieves a Claude Platform user profile, edits the name, and posts the whole object back. The update fails with a `400`. What's wrong with echoing it?**

The retrieved object includes `enforcement_status` and `enforcement_actions`, the two fields that report whether Anthropic has restricted or banned the profile. Anthropic sets those, and the API answers `400` to any create or update request that contains either one. Build the body of `POST /v1/user_profiles/{id}` from just the fields you're changing, since the endpoint leaves everything else alone.

If the job also needs to record your own verdict on an account, a suspension for instance, write it to `external_user_details.account_status`. That field is yours and is separate from `enforcement_status`.